The backend of a recipe-development app rebuilds the chat history on every request. To keep things tidy, it strips out the instruction that lowered Claude's effort last turn, and sometimes reinserts it near the top.

That habit conflicts with how per-message effort works. This beta feature of the Claude API (header `mid-conversation-output-config-2026-07-01`) changes the effort level through a `system` message with empty `content` and an `output_config.effort` value. The message should be appended after everything already sent, and later requests should include it at that same position.

On models with preserved thinking, inserting the message earlier, moving it, or removing it invalidates the thinking blocks that come after it. The `prefix_mismatch_behavior` setting is where the API's handling of those blocks is defined. For the recipe app, the fix is to store the effort message as a permanent part of the history.